**Declarations behind `reach: privileged`**

`privileged` is a value of `reach`, the Claude Enterprise Plugins API's summary of how far a plugin version reaches. A version that is not `remote` (the value for an MCP server or CLI) receives it by declaring any of these:

- A hook of any type, including one that posts to a URL.
- A monitor, a background command that keeps running during a session. `monitors/monitors.json` counts.
- An LSP (Language Server Protocol) server. A root `.lsp.json` counts.
- A workflow, a script Claude Code can run. Any file in a root `workflows/` folder counts.
- Settings applied to the member's app.